The input-to-output specification of Claude Fable 5.1 reads "Text and images → text." The left side names what a request may contain: written text as well as images. The right side names what comes back, which is text only. Claude Fable 5.1 can therefore take a scanned diagram as input and describe it in words, but an image is not among its output types.